When Facebook and Instagram ad skills need to run live instead of on Ads Manager exports, the address involved is `mcp.paidsync.ai`. The component that connects there is named Paidsync, and it is listed among the things included in Meta Ads Skills by PaidSync.ai, a plugin on the Claude marketplace that bundles this connector with its Meta advertising skills.